**When a skill's `allowed-tools` field has no effect in Claude Code**

A skill or `.claude/commands/` file can carry `allowed-tools` frontmatter that Claude Code disregards. From v2.1.282, this affects files in a repository's `.claude/` directory, in an `--add-dir` directory, and in `~/.claude/skills/` or `~/.claude/commands/` (claude.ai-synced skills among them), plus plugins with a `.claude-plugin` manifest inside `~/.claude/skills/` or the project's `.claude/skills/`. Plugins installed from a marketplace or synced from claude.ai join the list at v2.1.284, unless their source is exempt. The cause is the managed setting `allowManagedPermissionRulesOnly` being set.